Error events carry Claude API errors that occur once streaming is under way. At that point the API has already answered with HTTP 200, so the error travels inside the stream as an event. The SDK makes no retry for such a request. A request that fails before its stream starts is a different case and produces the ordinary SDK errors, caught by error code, HTTP status or connection failure.